Marisol runs a commercial landscaping company and has a call tomorrow about a maintenance contract for an office park. She suspects the record of that deal in her CRM, the system where she tracks customers and sales, hasn't been touched in weeks, and she wants it checked before she dials.

Anthropic's small-business plugin, published in the anthropics/knowledge-work-plugins GitHub repository, includes a skill called `crm-autopilot` with a deal cleanup checklist for this. The checklist runs when the user says "clean up HubSpot," "clean up Salesforce," or "is this deal up to date," scoped to a specific deal. Marisol can ask Claude "is this deal up to date" and name the office park contract. The checklist sets out which fields Claude checks on that one deal and what evidence it needs before flagging any of them.